While reading output saved by a provisioning script, Aisha finds the string `svac_01SDCCSbTxrXDpWc1phhtcfK` and cannot tell whether it refers to a coworker, a key or something else.

The prefix answers the question. In the Claude API, `svac_` marks the tagged ID of a service account, a named non-human identity within an organization. A tagged ID begins with a short tag showing what kind of thing it identifies. The value appears in the `id` field of the `ServiceAccount` object that `POST /v1/organizations/service_accounts` returns:

```json
{
  "id": "svac_01SDCCSbTxrXDpWc1phhtcfK",
  "name": "ci-deploy-bot",
  "type": "service_account"
}
```

This excerpt shows the difference between the two identifiers. The `name` is a slug that the admin chooses and sends in the request, while `id` is not a body parameter and arrives in the response.